**Enabling MCP events and fixing a missing events tool in Claude Code**

Subscribing to events from a Model Context Protocol server (public beta, Claude Code v2.1.345 or later) has to be switched on at launch. Users on macOS, Linux, and WSL run `CLAUDE_CODE_EXPERIMENTAL_MCP_EVENTS=1 claude`. Windows PowerShell users run `$env:CLAUDE_CODE_EXPERIMENTAL_MCP_EVENTS = "1"` followed by `claude`.

When Claude turns out to lack a tool for events, check the feature's requirements first, one of which is that Code Mode is off. If they are all satisfied, start a fresh session with one more variable that holds Code Mode off: `CLAUDE_CODE_EXPERIMENTAL_CODE_MODE` set to `0`.